**I used to fat-finger `/hepl`, hit Enter, and get help anyway. Now Claude Code complains. Is my install broken?**

Your install is fine; the behavior changed in v2.1.236. In earlier versions of Claude Code, if the command menu was showing a near match for what you typed and you pressed `Enter`, that match ran. This is why `/hepl` used to execute `/help`. From v2.1.236 on, an interactive terminal session runs nothing for the mistyped name and prints this instead:

```text
Unknown command: /hepl. Did you mean /help?
```

Submit the suggested name, `/help` in this case, to run the command you meant.